Fatima administers an insurance company's Microsoft Foundry resource. A colleague sent her a command for looking up a skill that puts the key in an `Authorization: Bearer` header, and she isn't sure her Foundry key belongs there.

For Microsoft Foundry, the Get Skill example authenticates with a header named `api-key`. The host is built from the Foundry resource name, and the path begins with `/anthropic` before `/v1/skills/$SKILL_ID`:

```bash
curl https://$ANTHROPIC_FOUNDRY_RESOURCE.services.ai.azure.com/anthropic/v1/skills/$SKILL_ID \
    -H 'anthropic-version: 2026-10-21' \
    -H "api-key: $ANTHROPIC_FOUNDRY_API_KEY"
```

Fatima fills `ANTHROPIC_FOUNDRY_RESOURCE` with her resource, `ANTHROPIC_FOUNDRY_API_KEY` with her key, and `SKILL_ID` with the skill's identifier. The key is the bare value of the header, with no `Bearer` prefix. Her colleague's version was the one for the Claude API at `api.anthropic.com`.